A router that sends easy questions to Claude Haiku 5.5 and hard ones to Claude Opus 5.6 can enable caching the same way on each path. The request may carry a top-level `cache_control` field (automatic caching) or `cache_control` on chosen content blocks (explicit cache breakpoints), because prompt caching in both forms is supported on every active Claude model. The platform can still narrow the choice, since automatic caching is unavailable on Amazon Bedrock (`bedrock-runtime`), where a top-level field produces a 400 error.